**My understanding was that an orchestrator should delegate immediately and never look at the task itself. Does Anthropic's orchestration mode example work like that?**

It recommends a different default. The example's `Workflow` tool, which runs subtasks as parallel agents through the Claude API, has a description that suggests a hybrid approach. Here is the Python text:

```python
"review as separate workflow calls, reading results between phases). A useful default "
"is hybrid: scout inline first to discover the work-list, then fan out over it.\n\n"
```

Scouting inline means the main agent examines the task on its own first and discovers the list of items that need work. It then fans out, handing that list to parallel agents as subtask prompts. The description calls this a useful default, alongside patterns such as adversarial verification and multiphase sequencing.